A data team lead is preparing a large overnight job that tags archived news articles with Claude. She wants these requests to run on ordinary capacity and stay off the priority kind.

Anthropic offers different levels of service for API requests, and the `service_tier` parameter chooses between them. In the Message Batches API (`POST /v1/messages/batches`), it is an optional field in each request's `params`. It determines whether the request uses priority capacity, if available, or standard capacity, and it accepts exactly two values: `"auto"` and `"standard_only"`.

For her tagging job, she adds this line to the `params` of each request, beside `model`, `messages` and `max_tokens`:

```json
"service_tier": "standard_only"
```

The setting is made per request, so a batch builder that loops over the articles should write it into every item.